The `warn-console-log` rule, an example in the hookify plugin from anthropics/claude-plugins-official, is configured by five fields in its YAML frontmatter, the block between the `---` lines at the top of the markdown file:

```yaml
---
name: warn-console-log
enabled: true
event: file
pattern: console\.log\(
action: warn
---
```

In order, the fields are `name`, `enabled`, `event`, `pattern` and `action`. The rule is switched on with `enabled: true`, its event is `file`, its regex pattern is `console\.log\(`, and its action is `warn`.